Sample conversations, which Anthropic calls "good" interactions, guide the responses of a customer support chatbot built on the Claude API. They are added to the prompt after the static content, meaning the fixed company and product information, has been written. Anthropic recommends at least 4–5 of them, and each should be representative of the ideal customer interaction. The Acme Insurance example, written in Python for `claude-opus-5-6`, includes five.